Feature support in the Claude API's Message Batches API is broad but not complete. Requests in a batch, which are processed asynchronously, can use most Messages API features, among them vision, tools and caching. The exceptions are specific: a batch request can't set `stream`, `speed`, `fallbacks` or `max_tokens: 0`. Async tools are excluded as well, which means neither the wait tool nor `status` on a `tool_result` can be used.